Rafael maintains an internal panel that draws an agent's to-do list by comparing a "before" list with an "after" list. His TypeScript Agent SDK application instead receives separate create and update results, so the panel shows nothing.

Claude Code offers two styles of task tracking and provides one of them at a time. Wherever these tools are available, it supplies the four Task tools: `TaskCreate`, `TaskGet`, `TaskUpdate` and `TaskList`. Setting `CLAUDE_CODE_ENABLE_TASKS=0` makes it provide `TodoWrite` instead, whose output holds `oldTodos` and `newTodos`, the shape Rafael's panel expects.

The setting chooses between styles only where the tools exist. In Claude Code v2.1.268 and later (TypeScript Agent SDK v0.3.268 onward), they are available by default only on Claude Opus 4.7, Claude Sonnet 4.6, Claude Haiku 4.5 and earlier models. Other models require opting in.